# How Claude Code's hook system grew in late 2025

A hook in Claude Code is logic attached to a named event, such as a permission request or a subagent stopping. Six releases between October 30 and November 18, 2025 widened both the list of events and the data that hooks receive.

**Evaluating with a prompt.** Version 2.0.30 (October 30, 2025) introduced prompt-based stop hooks. Two weeks later, version 2.0.41 (November 14, 2025) gave these hooks a `model` parameter, so a user could name a custom model to carry out the hook evaluation. That release also brought custom hook timeouts to the SDK.

**Filtering notifications.** Notification hook events gained matcher values in version 2.0.37 (November 11, 2025).

**Following subagents.** `SubagentStop` hooks received two new fields, `agent_id` and `agent_transcript_path`, in version 2.0.42 (November 15, 2025). The counterpart event, `SubagentStart`, arrived three days afterward in version 2.0.43 (November 18, 2025), which also put a `tool_use_id` field on the `PreToolUseHookInput` and `PostToolUseHookInput` types.

**Answering permission requests.** Version 2.0.45, also dated November 18, 2025, added the `PermissionRequest` hook. With it, custom logic could approve or deny a tool permission request automatically. Support for Microsoft Foundry shipped in that same version.

A hook written against one of these events or fields depends on the version that introduced it. The installed version is printed by:

```bash
claude --version
```

An installation reporting 2.0.42, for example, predates both `SubagentStart` and `PermissionRequest`, but it already includes prompt-based stop hooks, their `model` parameter and the two `SubagentStop` fields.